**`ENABLE_TOOLS = True`: Stage 1 of the guided demo**

`ENABLE_TOOLS` is the first switch in `config.py` of the agent-sdk-workshop guided demo, and turning it on gives the Python Claude Agent SDK agent (model `claude-sonnet-4-6`) its research tools:

```python
ENABLE_TOOLS = True
```

Rerun with the same briefing request and the answer is grounded in retrieved data, with specific dates, dollar figures and recent product launches, all cited. On a follow-up that needs cross-referencing, such as "who did they hire recently and where did that person come from?", the agent returns to its tools.